Running bare `cargo run` on the Rust chatbot from the Model Context Protocol (MCP) client tutorial prints `Usage: cargo run -- <server_script_or_binary> [args...]` and ends the process with exit status 1. The client needs a server command, which is everything typed after `cargo run --`. Those words are collected as the MCP server command, after the program name is dropped, by the client's `main` function.

```bash
cargo run -- python path/to/server.py
cargo run -- node path/to/build/index.js
cargo run -- path/to/server-binary
```